After updating the app on his phone, a freelance photographer looks through his watch and finds no sign of the assistant. He had planned to ask it questions by voice while scouting locations on foot.

Anthropic's instructions for Claude for Apple Watch include a step for this case. If Claude doesn't appear on the watch, the user installs it from the Watch app on the iPhone. The usual start is to update Claude on the iPhone and then open it on the watch, and the manual install covers the situation in which there is nothing there to open. The photographer goes to the Watch app on his iPhone and installs Claude from there. He then opens Claude on his Apple Watch with the iPhone nearby and starts a new voice conversation.